Each term, a youth orchestra's scheduling tool receives rehearsal calendars as PDFs and must produce an Excel roster, a Word letter to families and a slide deck with resized section photos. The developer wonders which packages to bundle so that Claude can do this.

Nothing needs bundling with the Claude API's code execution tool (`code_execution_20260120`), which lets Claude run code in a sandboxed container. Its pre-installed file-processing libraries cover every step:

- PDFs: pypdf and pdfplumber
- Excel workbooks: openpyxl and xlsxwriter
- Word documents: python-docx
- PowerPoint decks: python-pptx
- Images: pillow

These seven need no installation in the sandbox, and other packages cannot be added at runtime because the container has no internet access. When saving downloaded files to disk, the app should sanitize filenames with `os.path.basename()` and write to a dedicated output directory.